The scopes in a `WWW-Authenticate` challenge are the permissions that an MCP server requires in order to satisfy the request at hand. Model Context Protocol (MCP) authorization for HTTP-based transports, version 2026-07-28, therefore says that MCP clients MUST treat them as authoritative for the current operation. If a server challenges a request with `scope="files:read"`, for example, the client takes `files:read` as what that operation needs.